**I picked our bucket on the Enterprise Frontier Safeguards card and saved the workspace. How can I tell the save really went through?**

Look at who reviews cases. In the Enterprise Frontier Safeguards (EFS) beta, saving a workspace with your bucket in the Claude Console switches Anthropic Human Review off, and that can take up to 2 hours. Go to the Workspaces page, open the workspace's side panel, and check that **Case review by** says **My organization**.

If it says something else, open the workspace on the Data retention page and click **Save** once more, even with nothing changed. Should you be unable to do that, or should **Case review by** still not show **My organization**, contact your Anthropic account team before sending real traffic.